At a logistics firm, the head of customer success notices that one phrase describing the company appears in a pitch deck, an email template and a call transcript. A different tagline shows up only once, and a newer memo disagrees with it. He wants to know whether repetition counts for anything.

It does in the source-ranking algorithm of the discover-brand skill, part of Tribe AI's Brand Voice plugin for Claude Cowork. Cross-Source Consistency is the fifth ranking factor, weighted 10%, and it exists so that elements corroborated across multiple sources rank higher. An element found in 3 or more independent sources scores 1.0. Two independent sources give 0.7, and a single source gives 0.4. An element contradicted by another source drops to 0.1. If his three documents are independent, the shared phrase earns 1.0, while the disputed tagline earns 0.1.